**`CLAUDE.md` at a plugin root**

A `CLAUDE.md` file placed at the root of a Claude Code plugin isn't loaded as context, so the instructions in it don't reach Claude that way. Running `claude plugin validate`, the shell command that checks a plugin, produces a warning when it finds such a file. Instructions that are meant to load into Claude's context belong in a skill, whose default location in a plugin is `skills/<name>/SKILL.md`.